**The Errors tab in `/plugin`**

The **Errors** tab, reached by running `/plugin` in Claude Code, is the place to look when a code intelligence plugin is installed but no diagnostics line appears after Claude introduces an error. A row in this form names the language server binary that you need to install:

```
Executable not found in $PATH: "<binary>"
```

The quoted name is the missing binary.